At a law firm, practice manager Imani has been squeezing codes into Claude project names, producing titles like "Lease review CC-1042 matter 88." She wants the cost code and the client matter recorded separately so that she can report on either.

Project tags, in beta on Claude Enterprise plans, separate them. The feature uses two pieces. The tag is the category being reported on, like `cost_code` or `client_matter`. The value is the code itself, like `CC-1042`. An owner creates the tag and its values, and anyone who can edit a project can set the value for that project.

A project can have up to 16 tags, so Imani's lease review can carry both `cost_code` and `client_matter`. Each tag holds one value per project, however, so the project can't have two different `cost_code` values at once.